A customer's answers to questions about an RFQ may arrive in a later chat, and each answer has to be paired with the right question without guesswork. To make that possible, the exact text of the question email, with the numbering as it was sent, is saved in the intake form, and an estimator's edited version replaces the draft when they report changing it before sending. The Claude for Manufacturing plugin's customer-inquiry-intake skill puts this text in the `open_questions` field.